`inferenceVertexCredentialsFile` is the Claude Desktop on 3P configuration key used for service-account key authentication to Google Cloud's Agent Platform (formerly Vertex AI). A service-account key is the simplest way to get started, and it fits a proof of concept or a single team. It is not recommended for broad rollout. The key file is a long-lived secret that has to sit on every device, and because all users share one service account, Cloud Audit Logs carry no per-user identity.